Cloud sandboxes is the default way Claude Managed Agents is hosted. Under it, Anthropic operates all three pieces: the sandboxes, the service, and the model. A sandbox is the isolated workspace, such as a container or a VM, where an agent's tools run commands and work on files. The service covers the API, the agent loop, and storage for agents, sessions, and session history. The alternatives, self-hosted sandboxes and self-hosted Managed Agents, move one or both of the first two pieces to you.